After two days of checking the eval behind a crossword-hint app on the Claude API, a junior engineer has found no defects. The scored cases look right, the grader behaves consistently and the headline number recomputes from the per-case grades. He worries that an empty list looks lazy and begins inventing minor quibbles about variable names.

Those quibbles can go. Anthropic's eval health checklist treats an audit that finds nothing wrong as a valid result and warns against manufacturing concerns. When an eval passes the checks, the report says that things are fine. The engineer writes that he examined the cases, the harness that runs them and the grader, and found nothing that undermines the prompt comparison. He can still suggest keeping the suite current with new production failures, a practice worth raising whatever an audit finds.